Hoping to reset things, a marketing analyst ran her claude.ai import a second time in Claude Desktop on third-party (3P), the mode that uses her company's inference provider. Claude in Chat still couldn't read her campaign project's folder, so she considered wiping the import and starting over.

Neither approach works. Importing a project again doesn't make its folder readable in Chat. If she removes the import under **Import history** in **Settings > Import & export**, or deletes the project, and then imports from claude.ai again, the new project uses the same folder, and she has to add that folder to the new project again.

The fix is on the project's page: click **Add** next to **Folder**, note the path of the dimmed folder under **Recent**, select it through **Choose a different folder**, and start a new conversation in the project.